A video studio's agent kicks off renders that take around twenty minutes. The developer turned on async tools for the Claude Managed Agents session, so the agent can chat while a render runs, and assumed that long jobs would now be fine. They still time out.

Async tools let the agent continue working during a call, but each call keeps its time limit. A `bash` call gets about 5 minutes. A custom tool served by `EnvironmentWorker` or by the session tool runner gets 325 seconds. Neither is long enough for this render.

A custom tool that the studio's own code answers, without either helper, has no limit. Make the render such a tool: start the job when the `agent.custom_tool_use` event arrives, and when it finishes send a `user.custom_tool_result` whose `custom_tool_use_id` is that call's ID.